When a tool built with Claude should think about what its user has chosen instead of only presenting content, the person has to ask for that capability. An artifact, the interactive app Claude creates in the chat, is able to call Claude itself. The wording that requests this is short: tell Claude to "have the app call Claude" or to "embed AI in the app".